Claude Cowork is an Anthropic product that gives Claude access to a user's local files and lets it complete tasks autonomously. Anthropic describes it as providing "agentic capabilities for non-technical knowledge work." At Zapier, for example, marketing and engineering staff have used Cowork for homepage concepting, inbox triage, an influencer marketing dashboard, and an analysis of engineering bottlenecks, as told in Anthropic's customer Q&A with the company.